Neither a cloud session nor a session started with `claude remote-control` is able to sync a design system to an artifact on claude.ai. If you tried from one of those, move to a new local Claude Code session, and make sure your plan and sign-in make artifacts available there. That local setup is what `/design-sync` requires to publish a React repository's components.